**Q: I'm looking at the self-hosted sandbox demos in anthropics/claude-quickstarts. What does the Cloudflare Worker one do differently from the Cloudflare Containers one?**

It drops the container. The demo in `managed-agents/self-hosted-sandboxes/cloudflare-worker/` has the same overall shape as the `cloudflare-containers` variant: a webhook arrives, the work queue is drained, and each session gets its own runner. In the Worker variant, that runner is a Cloudflare Durable Object, defined in `src/runner.ts`. It runs the TypeScript SDK's `client.beta.sessions.events.toolRunner()` against a fake filesystem that lives inside the isolate and is defined in `src/tools.ts`. The agent's tool calls are therefore handled by code in the Durable Object, with no container started for the session.